**Q: On Claude Platform, can't I just use my regular Developer API key to read flagged messages? Every read in the Safety Cases API gives me a 404, so I figured the messages were gone.**

The key alone explains those errors. On Claude Platform, a Developer API key returns a 404 on Safety Cases API message reads, so all of your reads fail that way. Switch to an access token for flagged messages. Also unset `ANTHROPIC_API_KEY` and `ANTHROPIC_AUTH_TOKEN` if either holds some other credential:

```bash
unset ANTHROPIC_API_KEY ANTHROPIC_AUTH_TOKEN
```

If every read still returns 404 with the right token, compare your requests with the limits on message reads and try again later.